**URL template variables**

URL template variables are placeholders written in `{curly_braces}` inside the `url` of a remote Model Context Protocol server listed in the MCP Registry (in preview). They enable multi-tenant deployments, in which a single server definition supports multiple endpoints with configurable values. Users provide the value while configuring the server, and the template resolves: `https://{tenant_id}.analytics.example.com/mcp` becomes, for example, `https://us-cell1.analytics.example.com/mcp`.